During a code review, an IT administrator at a publishing house notices that a teammate's configuration for the company Slack sets instructions for Claude but says nothing about whether Claude is on or off. She wonders if the omission is harmless.

It may not be. In the Anthropic Terraform provider's `anthropic_beta_claude_tag_slack_workspace` resource, the `enabled` setting says whether Claude is on. Leaving it out makes Terraform clear the stored value so that it is inherited. Clearing `enabled` can turn Claude on in a workspace where it was off, or off in a workspace where it was on. The provider's documentation therefore says to set `enabled` to the value wanted.

Her team wants Claude kept off for now, so she asks for this:

```terraform
settings = {
  enabled      = false
  instructions = "Keep replies short."
}
```